**Q: `browser_batch` says "Permission denied" after a redirect. Claude in Chrome, auto mode. Fixed?**

Yes, in Claude Code 2.1.275. That version changed Claude in Chrome so that, in auto mode, it skips the extension's per-site check for calls that the classifier has approved. Bypass mode already skips that check, and auto mode now does the same for those calls.

This change is what fixed the "Permission denied" error from `browser_batch` after a redirect. Note the condition: in auto mode, the per-site check is skipped for classifier-approved calls specifically.